**I keep hearing that Millennium's "digital risk analyst" is going to replace its risk managers. Is that the idea?**

No. Anthropic describes the digital risk analyst it is co-developing with Millennium, the alternative investment management firm, as an AI teammate. It is meant to work alongside Millennium's risk managers and under their supervision. Its job, as Anthropic put it in August 2026, has two parts: surfacing new risk insights, and forming opinions on risk exposure across asset classes. The risk managers remain the supervisors of that work.